Some clinical professors want to see every client-facing or court-bound piece of student work before it leaves the clinic, with a logged record of each approval. Anthropic's legal-clinic plugin supports this by holding such output in a queue until the professor has reviewed it and either approved or edited it. The `supervisor-review-queue` skill is switched on for the purpose. In the plugin's setup skill, `/legal-clinic:cold-start-interview`, this option is named the formal review queue supervision style.